Most of the AI pitches that reach one product owner are about writing code, while much of his week goes to early research, mockups and release planning. He wonders whether any large company uses AI in those stages as well.

Travelers does, by the account in Anthropic's customer case study "Deepening risk expertise through AI." The company is integrating AI throughout the software development lifecycle, meaning the stages that software passes through on its way to release. The case study names five of them: discovery, design, build, test and deployment. It adds that Claude supports faster prototyping and smarter analysis across the Travelers enterprise.

His own role appears in the story too. Product owners were among the nearly 10,000 people at Travelers who received Claude assistants in January 2026, alongside engineers, data scientists and analysts.